Every time a catering-order agent on Claude Sonnet 5.5 gets a supplier price back from a tool, the app appends the same one-turn system reminder to stay under the client's budget. Customer comments typed mid-task are forwarded as system messages too. Testers report that both are sometimes ignored.

Two model behaviors explain it. Claude Sonnet 5.5 can treat the operator's own instructions and reminders as a prompt injection when they follow every tool result. A turn-scoped reminder (a system message with `clear_at: "next_user_message"`, beta header `mid-conversation-system-clear-at-2026-08-21`) therefore shouldn't be sent after each one on this model.

The second behavior applies to Claude Haiku 5.5 as well as Claude Sonnet 5.5: a user's words placed in a system message after tool results can be dismissed as an injection. Move customer comments into the user message, as a text block after the last `tool_result`, and stop attaching the reminder to every round.